The brand-voice-enforcement skill in Tribe AI's Brand Voice plugin for Claude Cowork counts "applying all voice attributes at maximum intensity" as a mistake. Voice attributes are the personality traits that define a brand, such as Confident or Direct in the skill's illustrative table. The skill's reasoning is that not every attribute needs to shine in every sentence. It directs Claude to let 2-3 attributes lead, chosen for the type of content being written.